Costs have crept up in a foraging guide app that identifies wild mushrooms, although users see nothing wrong. The app resends refused questions to a second Claude model with a fallback credit token, which under the Claude Platform beta `fallback-credit-2026-07-01` should bill previously cached tokens at that model's cache read price. The retries are best-effort, meaning that they succeed at the normal price when the token fails, so a failure still produces an ordinary answer.

The cause is reported in the retry's response, at this path:

```
usage.fallback_credit.status.reason
```

Writing that field to the app's logs on each retry shows why tokens are failing. Finding out early matters, because a retry that was served at the normal price is never credited later. A fix lowers the cost of future retries only.